The session field `async_tools` in Claude Managed Agents holds an object with a `type` key. Setting it to `{"type": "enabled"}` turns on async tools, which let the agent carry on working while its tool calls run. Leaving the field out of the create request gives the session `{"type": "disabled"}`. The API does not read `null` as "use the default"; it answers with a 400 error. In the Python SDK, the enabled form looks like this:

```python
session = client.beta.sessions.create(
    agent=AGENT_ID,
    environment_id=ENVIRONMENT_ID,
    async_tools={"type": "enabled"},
)
```